# Worked example: continuing a session stored in Postgres

A developer has copied `PostgresSessionStore`, the reference Postgres `SessionStore` adapter of the Claude Agent SDK for Python, into a project. A `SessionStore` keeps transcript entries in a backend; this one is example code, not packaged and not maintained as production code. An earlier conversation was saved through it, and the developer wants to pick it up again.

Resuming takes two options together: the store in `session_store` and the earlier session ID in `resume`.

```python
import asyncpg
from claude_agent_sdk import ClaudeAgentOptions, query

from postgres_session_store import PostgresSessionStore

pool = await asyncpg.create_pool("postgresql://...")
store = PostgresSessionStore(pool=pool)
await store.create_schema()  # idempotent CREATE TABLE IF NOT EXISTS

async for message in query(
    prompt="Continue where we left off",
    options=ClaudeAgentOptions(
        session_store=store,
        resume="previous-session-id",
    ),
):
    ...
```

The old rows are still in `claude_session_store` unless someone has removed them, because the adapter never deletes rows on its own. Expiring transcripts according to your compliance requirements means adding a scheduled `DELETE FROM claude_session_store WHERE mtime < $cutoff` or partitioning the table by `mtime`.

While inspecting the rows, the developer sees object keys in a different order from the one in which they were written. The cause is the column type: entries are `jsonb`, which returns keys sorted with the shorter ones first and then by byte order. No workaround is needed for the SDK's lite-parse tag scan. When the SDK's `*_from_store` read helpers re-serialize an entry, they move `"type"` to the first position, which keeps that scan working.